**Q: My repo commits `.mcp.json` and `.claude/settings.json` with hooks and permission rules. Since cloud threads in my Claude Code project work on that repo, they'll load all of that, right?**

They won't. In Claude Code Projects (public beta), a cloud thread is a worker session that runs in the cloud, and it begins with the project's repositories and files, the project's instructions and memory, and the `CLAUDE.md` in each of the project's repositories. Left out are the servers defined in the repositories' `.mcp.json`, along with the hooks, permission rules, and `env` in their `.claude/settings.json`. The Claude Code setup on your own machine doesn't carry over to cloud threads either; they pick up nothing from it.